**`server/discover` and `UnsupportedProtocolVersionError`**

`server/discover` is the Model Context Protocol (MCP) call that shows which protocol versions a server supports, and it is used to verify protocol compatibility when a server fails to connect. The supported versions also appear in an error: an `UnsupportedProtocolVersionError`, which has the code `-32022`, lists the server's supported versions in its `data` field.